**Claude Agent SDK and `.env` files**

The Claude Agent SDK, in Python and TypeScript, reads the API key (`ANTHROPIC_API_KEY`) from the environment of the process that runs the agent. It doesn't load `.env` files automatically. A developer who keeps the key in a `.env` file has to load that file before calling the SDK, for example with the `dotenv` package.